Which matter is currently active in the ip-legal plugin of Anthropic's claude-for-legal repository is recorded in exactly one place, without a separate state file. The matter-workspace skill's `switch` subcommand changes that record to a chosen matter, while its `none` subcommand writes `none — practice-level context only` there. The record is a single line in the practice-level CLAUDE.md, found under the `## Matter workspaces` heading and labelled `Active matter:`.